Noor's monorepo holds a frontend in `apps/web` and an API in `server`. The frontend can live on any port, but the API has to be on 8080.

In the Claude Desktop Code tab, `.claude/launch.json` accepts several preview servers in `configurations`. Each has its own `cwd`, a working directory relative to the project root:

```json
{
  "version": "0.0.1",
  "configurations": [
    {
      "name": "frontend",
      "runtimeExecutable": "npm",
      "runtimeArgs": ["run", "dev"],
      "cwd": "apps/web",
      "port": 3000,
      "autoPort": true
    },
    {
      "name": "api",
      "runtimeExecutable": "npm",
      "runtimeArgs": ["run", "start"],
      "cwd": "server",
      "port": 8080,
      "env": { "NODE_ENV": "development" },
      "autoPort": false
    }
  ]
}
```

The `autoPort` field handles port conflicts. The frontend picks a free port if 3000 is taken, while the API requires 8080 exactly and Claude fails with an error if that port is in use.